**Q: Since the Claude Tag gateway sample sanitizes paths, I figure it checks query parameters too and my service can trust them. Right?**

No. The gateway in anthropics/claude-tag-wif-gateway-sample does not read or check the query string, so your downstream service must validate it.

What the gateway does is forward the query string as received. Repeated parameter names, the order they came in, and their encoding all reach your service unchanged. The one alteration is that characters a URL cannot carry are percent-encoded. Path segments are checked for traversal before proxying, but nothing comparable is applied to the query.